`UserMessageParam.Content` can hold a `List<ContentBlockParam>`, the shared container for the blocks of a user turn in the Claude API C# SDK. Images go in as `ImageBlockParam`, text as `TextBlockParam`, documents as `DocumentBlockParam`, and search results as `SearchResultBlockParam`. All four are written as entries of that one list.

```csharp
new UserMessageParam
{
    Content = new List<ContentBlockParam>
    {
        new ImageBlockParam { Source = new UrlImageSource { Url = "https://example.com/chart.jpg" } },
        new TextBlockParam { Text = "Describe this chart." },
    },
},
```